Starting a Zoom meeting as host through the Meeting SDK on the Web often needs a ZAK, and the signature's role has to match the action. When the role is mismatched or host requirements are missing, a failure common to these Web "start" flows can result. The Zoom plugin's Meeting SDK Signature Playbook, part of a partner-built Claude plugin, identifies that failure as error 4003 Invalid Parameter.